Tool result errors are failures that occur while the Claude API's tool search tool is executing. They differ from the 400 errors that block a request outright: the status is 200 and the details sit in the body. The `tool_search_tool_result` block's `content` then has the type `tool_search_tool_result_error`, with an `error_code` and an `error_message`.

```json
{
  "type": "tool_search_tool_result",
  "tool_use_id": "srvtoolu_01ABC123",
  "content": {
    "type": "tool_search_tool_result_error",
    "error_code": "invalid_tool_input",
    "error_message": "Invalid regular expression pattern: missing ) at position 1"
  }
}
```